# The Three Files of the Vercel Self-Hosted Sandbox Quickstart

Anthropic's `anthropics/claude-quickstarts` repository includes, under `managed-agents/self-hosted-sandboxes/vercel`, a demo that runs each managed-agent session in its own Vercel Sandbox. A self-hosted environment acts as a work queue, and three files divide the job of serving it.

**`api/webhook.ts`** is the Vercel Function that receives Anthropic's `session.status_run_started` webhook. `POST` is its only export. The function caps the request body at 1 MiB and checks the webhook signature before it touches the queue. After that it repeats two steps, polling for a work item and acknowledging (acking) it, until the queue is empty, with a limit of 25 items. A work item whose environment is wrong, or whose ID has the wrong shape, is skipped.

**`runner/runner.mjs`** is the program that runs inside the sandbox. It decodes the sessions token from the `ANTHROPIC_WORK_SECRET` environment variable, builds the Anthropic client with that token, and calls `handleItem()`. That method is the per-item form of the TypeScript SDK's `EnvironmentWorker`: it services one work item that something else has already claimed.

**`vercel.json`** holds the deployment settings. It gives the function `maxDuration: 60`, and its `includeFiles` setting makes the runner's code ship with the function, which uploads that code to each new sandbox.

The function and the runner execute in different places, so each needs its own copy of the SDK. Both the function and the `npm install` that runs inside the sandbox use `@anthropic-ai/sdk ^1.0.0`. As a result, the worker API in the sandbox matches the one the function was built against.